**Troubleshooting: 401, 403 and 429 responses from Claude in Microsoft Foundry**

Three HTTP status codes from Claude in Microsoft Foundry point to three separate problems: credentials, permissions, and request rate.

*`401 Unauthorized` or `Invalid API key`*

What to check depends on how the application authenticates. With an API key, verify that the key is correct. The Foundry portal shows it on the deployment's **Details** tab, which you reach under **Build** > **Models**. With Microsoft Entra ID, where the application sends an access token in the `Authorization: Bearer {TOKEN}` header, confirm that the token is valid and unexpired. These tokens typically expire after 1 hour.

*`403 Forbidden`*

The Azure account might be missing necessary permissions. Access is managed with Azure role-based access control (RBAC), so make sure an appropriate role is assigned. **Foundry User** and **Cognitive Services User** are two examples.

*`429 Too Many Requests`*

The application has gone over its rate limit. Add retry logic with exponential backoff, meaning that the wait grows with each successive retry. You can also consider asking for a higher limit, either through the Azure portal or through Azure support.

| Response | First thing to check or do |
| --- | --- |
| 401 with an API key | Compare the key with the one on the **Details** tab |
| 401 with Entra ID | Check token validity and expiry |
| 403 | Check the Azure RBAC role assignment |
| 429 | Back off and retry, and consider a limit increase |